# Troubleshooting: Cowork events keep arriving after Clear

**Applies to:** Cowork OpenTelemetry monitoring on Team and Enterprise plans, configured under **Monitoring** in **Organization settings > Data and privacy**.

The **Clear** button removes the collector settings. If your settings show the **Content capture** checkboxes, which choose the content that events carry beyond metadata, it removes your saved selection too. New chats and new cloud sessions send nothing afterward, but several other cases lag behind.

**Symptom: a brand-new session on a user's computer still reports to the old collector.**
Claude Desktop on that computer has not loaded the change. Until it does, new local Cowork sessions can send events to the collector you removed. They stop once the change is loaded.

**Symptom: a local session that began before Clear keeps reporting.**
This is expected. Cowork sessions that already started on a user's computer can continue to send events to the removed collector.

**Symptom: a running chat or cloud session still sends events that include content.**
Chats and cloud sessions that were running when you clicked **Clear** can keep sending, content included, until they stop running. If you saved a different collector in the meantime, those events can go to it.

**Symptom: you saved collector settings again, every checkbox is clear, and content has returned.**
Clear checkboxes after **Clear** do not amount to a saved selection. A Cowork cloud session that started while a checkbox was selected can carry that content again until you save one. Click **Save with none selected**, which appears once your other changes are saved. The content disappears after the session next stops running.